Without network access, a developer upgrading the Claude API's Python SDK from 0.x can't look up which 1.x releases are published. The upgrade can still proceed with a range that allows any 1.x version of `anthropic` and stops short of 2.x, as long as the pin is noted as unverified. That range is written `>=1,<2`:

```text
anthropic>=1,<2
```